An online furniture store regenerates its product descriptions with Claude. On the developer's own machine the script authenticates fine, because she ran `ant auth login` and signed in through the browser window it opened. Now the script is moving into the build pipeline to run on every catalog update, with nobody present to click anything.

Claude Platform separates these two cases. Signing in with the `ant` command-line tool is the recommendation for local development. For code that calls the Claude API from CI (an automated build and test pipeline), or from a server with an identity provider, the method to set up instead is Workload Identity Federation.

So she keeps the CLI sign-in for work at her desk and configures Workload Identity Federation for the pipeline. The same choice would apply if the job later moved to a server that has an identity provider.